# Welcome Note for a New Engineer: Exploring Our Agent Skills Safely

You now have an API key for Claude Platform, and you will want to see which Agent Skills we use. Skills are folders of instructions, scripts and resources that extend Claude. Anthropic manages the pre-built ones, and custom ones are uploaded to a workspace.

Begin by listing them with the Python SDK:

```python
import anthropic

client = anthropic.Anthropic()

for skill in client.skills.list():
    print(f"{skill.id}: {skill.display_name} (source: {skill.source.type})")

custom_skills = client.skills.list(source="custom")
```

The loop covers everything the workspace can reach, and `skill.source.type` shows each entry's type. Passing `source="custom"` narrows the result to uploaded Skills. The List Skills API supports pagination too.

Once a particular ID interests you, switch calls. `client.skills.retrieve(skill_id=...)` returns the details of that single Skill, including `display_name`, `latest_version_id` and `created_at`.

Please treat what you find with care. Custom Skills have no per-user, per-conversation or per-session ownership. Your key can read, use and delete every custom Skill in a workspace that it can access, including those that colleagues uploaded, and their keys can do the same to yours.

The Default Workspace deserves a separate warning. Every service account can use it, and so can every user whose organization role allows API access. Being added to another workspace, as you were added to our team's, gives access on top of the Default Workspace and does not replace it. If you build a Skill that has to stay apart from others, put it in its own workspace and reach it only with keys scoped to that workspace.